**Claude Code printed `that repository isn't trusted yet`. I already trusted my project, so why is it complaining?**

The message is about a different git repository from your project. It means Claude Code skipped the skills in another repository, such as a submodule or a clone located inside your project directory. Trusting the outer project doesn't cover it.

Say your project contains a submodule at `vendor/shared-tools/` with its own `.claude/skills/` folder. That submodule is a separate git repository, so its skills stay unloaded and you see:

```text
that repository isn't trusted yet
```

To use those skills, trust that repository separately from your project.